**Our older Claude API wrapper sends beta headers for batches, prompt caching and PDFs. Those are still required, right?**

No, none of the three needs one. A beta header is the request header that opts you in to a beta feature, and on December 17, 2024, five Claude API features became usable without it:

- The Models API, for querying models and validating model IDs
- The Message Batches API, for asynchronous bulk processing
- The Token counting API, for counting tokens before you send
- Prompt caching, for reusing prompt content
- PDF support, for analyzing text and visuals in PDFs

Batches, caching and PDFs are all on that list, so your wrapper is carrying a leftover from the beta period. You can call those features with no beta header.